**Two engineers debug a Claude API agent's history**

Priya's agent, written with the Go SDK, uses thinking (Claude's reasoning, returned as `thinking` blocks) together with async tool calls and compaction at a token threshold.

**Priya:** I get two different rejections. The first is a 400 saying that "`thinking` or `redacted_thinking` blocks in the latest assistant message cannot be modified." I compared the last assistant turn with the response, and they match.

**Tomás:** Compare the older turns as well. The message says "latest", but the offending block can be in any assistant turn. Does anything edit, reorder or drop thinking blocks?

**Priya:** A cleanup pass strips `redacted_thinking` blocks from early turns.

**Tomás:** Stop doing that. Every assistant turn has to go back as it arrived, those blocks included. What is the second error?

**Priya:** It contains `The block is bound to a different conversation`, and it appears only in long sessions.

**Tomás:** One cause fits that pattern. An async tool call was still running when compaction happened at the token threshold, and afterwards you edited or removed it.

**Priya:** When a newer result comes in, I overwrite the old one.

**Tomás:** Leave the call and its latest result alone in `Messages`. That is the field name in Go and C#, and elsewhere it is `messages`. Later results go into new blocks.

**Priya:** And if the error persists after that?

**Tomás:** Then another cause may be at work, since this is only one of them. If you ask support, send the response's `request-id` header and paste the error message in full, with the `messages.{i}` indexes intact.